**Package types in the MCP Registry**

The MCP Registry, currently in preview, supports several package types for Model Context Protocol (MCP) servers, among them npm, PyPI, NuGet and Cargo (Rust). Ownership verification is not one shared procedure, because every type has a method of its own. For npm the registry checks the `mcpName` property in `package.json`. For PyPI, NuGet and Cargo it looks for an `mcp-name: $SERVER_NAME` string in the package README, where `$SERVER_NAME` is the server's name.